A real estate agent preparing for a meeting with a seller has two separate questions about the house: what its features are, and what it is worth. Cotality's MCP server, available through a listing in the Claude marketplace, includes a tool for each:

```
pd-get_property_characteristics
pv-get_property_value
```

`pd-get_property_characteristics` is the tool for property characteristics, and `pv-get_property_value` is the tool for property value. The prefixes differ by one letter, `pd-` against `pv-`, and each is the only tool under its prefix among the server's 21. Cotality's listing counts real estate and appraisal among the workflows the server supports, and it mentions looking up property characteristics for specific addresses as an example use. The agent gets access by contacting Cotality's support or sales team.